An agricultural co-op mirrors Claude in Chrome activity into a warehouse table. An analyst deleted the saved prompt that checked grain prices on a schedule, and the developer expected its sessions to drop out of the API. They are still listed.

That is normal for local sessions, the ones Claude in Chrome runs on the user's machine from the classic side panel or a scheduled shortcut. After the Compliance API (Claude Enterprise only) has captured such a session, deleting the conversation or the shortcut that started it does not remove it, so the mirror cannot infer user deletions from the list. Capture itself has two exceptions: these local sessions are not captured while HIPAA readiness is enabled for the organization, or while zero data retention (ZDR) is in effect for those sessions.